A reporting specialist pastes her freshly created key into her HTTP client's bearer token box. The usage request fails with a 401 saying `x-api-key header is required`.

The Claude for Government Analytics API reads the admin API key from the `x-api-key` header. A key sent as `Authorization: Bearer` isn't read, so she sets the header herself, as anyone must whose client or SDK sends only that. The `anthropic-beta` header is also needed while the API is in beta:

```http
GET https://<claude-for-government-host>/gateway-api/v1/organizations/analytics/usage?starting_at=2026-10-31T00:00:00Z&ending_at=2026-11-07T00:00:00Z&group_by[]=model
x-api-key: <your-admin-api-key>
anthropic-beta: analytics-usage-cost-2026-08-24
```

A different 401, `invalid or revoked admin API key`, means she should check the key or create a new one. Deactivating an organization revokes its keys.